**Output cap for batch requests on Claude Opus 5.6?**

Keep each batch request to 128,000 output tokens or fewer. The limit is per request, so go through the requests your batch jobs build and lower any that ask for more than 128,000.

This is a migration step for code moving to Claude Opus 5.6 from Claude Opus 5.5, Claude Opus 5, Claude Opus 4.8, Claude Opus 4.7, Claude Opus 4.6, Claude Sonnet 5.5, or Claude Sonnet 5.